**Self-hosted runner wrapper scripts and required variables**

Wrapper scripts for the Claude Code self-hosted runner must pass certain variables on, and version 2.1.339 (December 7, 2026) changed which ones. A script that passes on a fixed list of variables needs these three names in the list:

```
SESSION_INGRESS_URL
CLAUDE_RUNNER_API_BASE_URL
CLAUDE_CODE_RUNNER_FORWARDER_ORIGIN
```